With an hour to cite-check a contractor analysis, a paralegal at a biotech company wants to know which authorities to pull first. The worker-classification skill in Anthropic's employment-legal plugin tells Claude to tag every citation, whether a classification test, statute, regulation or case, with where it came from.

Citations retrieved from a legal research connector carry `[Westlaw]`, `[CourtListener]` or the MCP tool name. Web-search citations carry `[web search — verify]`. Citations recalled from training data carry `[model knowledge — verify]`. Those the attorney supplied carry `[user provided]`.

According to the skill, citations tagged `verify` carry higher fabrication risk and should be checked first, so the paralegal starts with the web-search and model-knowledge items. The skill also instructs Claude never to strip or collapse the tags, which keeps each citation's origin visible in the output.